**Q: A colleague told me the customer-research skill wants knowledge base entries reviewed every quarter. True, and is there anything else on the upkeep list?**

Your colleague is correct: reviewing and updating entries quarterly is one of five knowledge base hygiene practices in the customer-research skill of Anthropic's customer-support plugin. The other four are to date-stamp all entries, to flag those that reference specific product versions or features, to archive entries that are no longer relevant, and to tag entries for searchability. For tagging, the skill names three dimensions, which are topic, product area and customer segment.